**Confused by the AWS options. Is "Amazon Bedrock" one thing as far as thinking titles go, or do I need to check more closely?**

Check more closely, because there are three AWS entries. Amazon Bedrock and Claude Platform on AWS match the Claude API: thinking titles, which are short status lines streamed during Claude's reasoning, are in beta on the Messages API with availability listed as "All models".

Amazon Bedrock's `bedrock-runtime` endpoint is treated separately. Titles are in beta there too, but for an explicit list of models, so confirm that yours is on it. That endpoint also carries a warning: Claude 4.6 and earlier models might reject the `thinking-display-titles-2026-12-01` beta header with a 400 error.